**Q: I pick the same folder and branch setup every single morning in Claude Desktop's Code tab. Can it remember that for me?**

Save it as an environment. Claude Desktop v2.42304.0 (2026-10-15) added environments to Code: you save a folder, SSH host, cloud environment or Remote Control machine, with a worktree and branch setting for each folder, and pick one when you start a session. A quick route is "Save as environment" at the top of a session, which saves where that session started.

Environments were not in third-party deployments at that release. Those deployments gained saved environments for folders and SSH hosts in v3.1623.0 (2026-10-20), with Anthropic-hosted cloud environments and Remote Control still unavailable.